After a PDF has been uploaded to the Claude Files API, a message refers to it by ID. With the Anthropic Java SDK (2.56.0 or later, without a beta header), the developer reads the ID from the upload's `FileMetadata` and builds a document block from it. The class for that block is `DocumentBlockParam`, and the builder method that takes the ID is `fileSource`.

```java
FileMetadata meta = client.files().upload(
    FileUploadParams.builder()
        .file(Paths.get("/path/to/doc.pdf"))
        .build());

DocumentBlockParam doc = DocumentBlockParam.builder()
    .fileSource(meta.id())
    .build();
```